**Q: What do I have to prepare so the Microsoft 365 connector uses the OS account picker on our Windows PCs and Macs?**

That is brokered sign-in. For the Claude for Government connector in Claude Desktop, the Entra app registration needs the broker redirect URIs and **Allow public client flows** set to **Yes**. Each device has requirements too:

- **Windows:** the device is Entra joined, Entra hybrid joined, or Entra registered.
- **macOS:** the Mac is enrolled in device management and registered in Entra ID. **Intune Company Portal** is installed, and an **Extensible SSO** configuration profile of type **Redirect**, pointed at the Microsoft Enterprise SSO plug-in, is deployed through device management.

Without an available broker, Claude Desktop automatically falls back to browser sign-in.